**The no-commentary instruction for Claude agents**

A no-commentary instruction tells an agent on the Claude API not to write text between its tool calls. Where nobody reads that text, the instruction is a candidate latency change, because it removes output tokens. It has to be tested, since it can cost quality: commentary can help keep the model on track during long tasks.